"Building AI agents for financial services", an Anthropic article, says financial institutions typically run on decades-old core banking systems that weren't designed for real-time AI integration. It lists four places where legacy integration problems often show up: core banking platform incompatibilities across vendors, departmental data silos requiring cross-system orchestration, legacy mainframe integration challenges, and real-time synchronization needs for time-sensitive trading decisions.